# Worked Example: A July Growth Pulse

The output template for the growth-pulse skill, part of Anthropic's Small Business plugin, includes a made-up July report that shows the intended shape. All figures below are illustrative.

**The headline names the problem.** It reads: "Lead volume is the best it's been all year, and the funnel is losing them at the quote stage."

**Findings carry numbers.** Each item under "What's working" must be specific and include the number. In the example, paid-social cost per lead fell 42% to USD 18, and referral revenue is up 22% with no spend behind it. Items under "What isn't" need the number and also the likely cause. The example reports that 38% more leads produced 4% more revenue, then locates the loss: 68 leads reached quote stage and 12 closed.

**Actions follow a fixed pattern.** Every item under "Do these three things" names an action, explains why by citing the number, and states what the action is worth:

```
1. **<Action>** — <why, citing the number> · <what it's worth>
```

The example ranks its actions by money, not by ease:

1. **Fix quote-stage follow-up.** 56 quoted deals went nowhere. At an average deal of USD 740, recovering a quarter of them is ~USD 10,000, the largest number on the page.
2. **Answer inbound faster.** First response takes 31 hours on leads that cost USD 18 each.
3. **Hold paid-social spend where it is.** The channel is performing, but one more month of data will show whether USD 18 per lead holds at higher volume.

The third item is a deliberate "don't do anything yet," and the template counts it as a real recommendation: wait for another month of evidence before scaling.